**Honestly, manifests and Entra attributes are not my thing. We use Vertex AI for Office agents and need a custom OpenTelemetry collector wired up. Is there a shortcut, or do I do it all by hand?**

Use the claude-for-msft-365-install plugin for Claude Code. It is the recommended and fastest path for direct provider deployments of Office agents, meaning those that authenticate against Amazon Bedrock, Google Vertex AI, or a gateway instead of Claude.ai. The plugin lives in the anthropics/financial-services GitHub repository:

```
https://github.com/anthropics/financial-services/tree/main/claude-for-msft-365-install
```

It walks you through generating the add-in manifest, registering Entra extension attributes, and standing up a bootstrap endpoint (a JSON endpoint you host that the add-in calls at startup). The two collector keys, `otlp_endpoint` and `otlp_headers`, come pre-wired. These configuration channels cover Microsoft Office deployments only.